How a platform delivers its identity token decides which variable to use for Workload Identity Federation with the Anthropic SDK. Some platforms write the JWT to disk, for example at `/var/run/secrets/anthropic.com/token`, and replace it as it rotates. Because the SDK rereads the file for every exchange, it picks up the latest version, and the path belongs in `ANTHROPIC_IDENTITY_TOKEN_FILE`. Other platforms provide no file and place the JWT in the process environment. For those, the literal token string goes in `ANTHROPIC_IDENTITY_TOKEN`.